**Can I rely on the citations in a reg-gap-analysis document as they stand?**

Not without checking them. The reg-gap-analysis skill in Anthropic's claude-for-legal repository (ai-governance-legal plugin) carries a cite-check warning: its citations were generated by an AI model and have not been verified against primary sources. Before relying on any of them, run a verification pass in a legal research tool. The skill names Westlaw, CourtListener or your firm's platform. The warning covers every kind of authority cited: statutes, regulations, delegated acts, guidance and cases. Each one should be checked for three things, namely accuracy, currency and subsequent history.